# Four Layouts of the Claude Customer Support Agent Compared

The Claude Customer Support Agent quickstart, part of the anthropics/claude-quickstarts repository, can include or exclude its left and right sidebars. That gives four layouts, and `package.json` has a development script and a build script for each.

| Layout | Development script | Build script |
|---|---|---|
| Both sidebars (default) | `npm run dev` or `npm run dev:full` | `npm run build` or `npm run build:full` |
| Left sidebar only | `npm run dev:left` | `npm run build:left` |
| Right sidebar only | `npm run dev:right` | `npm run build:right` |
| Chat area, no sidebars | `npm run dev:chat` | `npm run build:chat` |

The `:full` scripts add no separate layout. They behave the same as the plain `npm run dev` and `npm run build` commands, which produce the full app with both sidebars. The `:left`, `:right` and `:chat` scripts each remove at least one sidebar, and the `:chat` scripts remove both.

What differs between the scripts is the environment. Each one sets the appropriate environment variables before it runs or builds the application, and a `config.ts` file turns those variables into two booleans:

```typescript
type Config = {
  includeLeftSidebar: boolean;
  includeRightSidebar: boolean;
};

const config: Config = {
  includeLeftSidebar: process.env.NEXT_PUBLIC_INCLUDE_LEFT_SIDEBAR === "true",
  includeRightSidebar: process.env.NEXT_PUBLIC_INCLUDE_RIGHT_SIDEBAR === "true",
};

export default config;
```

Both comparisons test for the exact string "true". `NEXT_PUBLIC_INCLUDE_LEFT_SIDEBAR` governs `includeLeftSidebar`, and `NEXT_PUBLIC_INCLUDE_RIGHT_SIDEBAR` governs `includeRightSidebar`. Any other value leaves the matching boolean false, so that sidebar is excluded.

To pick a layout during development, run the desired script, for example `npm run dev:left`. To produce a build, use the desired build script, for example `npm run build:right`.